Neither web search nor web fetch executes in the sandbox of a Claude Managed Agents (beta) session. Both tools run on Anthropic's side. The environment type makes no difference here: the behavior is the same in a cloud environment, where Anthropic runs the sandbox, and in a self-hosted sandbox, where your worker program handles bash and file calls on your infrastructure.